Hiroshi stocks dozens of fishing lures in his tackle shop, and many individual patterns sell only a handful of units a month. One lure sold two units in a stretch last year and nine in the next, and he doubts that says anything about the season.

The seasonality reference in the inventory-planner skill, part of Anthropic's Small Business plugin, handles this by choosing where to measure. A seasonal factor, the multiplier derived from last year's sales, can be computed per item or per category. For items with thin individual history, Claude is told to prefer category-level factors.

The reason given is that a single SKU's (one stocked item's) year-ago numbers are noisy, while the category's are not. Provided Hiroshi has at least 400 days of history, his slow-selling patterns would take the factor computed for lures as a whole.